**Beyond code changes, is there anything account-level that could sink a switch from `claude-opus-5-5` to `claude-fable-5-2`?**

Two things: data retention and rate limits.

Retention comes before everything else. Claude Fable 5.2 requires 30-day data retention. An organization on a legacy zero data retention (Legacy ZDR) arrangement has to enable 30-day retention for the workspace, or confirm eligibility with its Anthropic account team. Otherwise every Claude API request to Claude Fable 5.2 returns a 400 `invalid_request_error`.

Then review rate limits before production traffic moves. Claude Fable 5.2 has a limit separate from Claude Opus 5.5's, and its token limits are lower at each tier, so the capacity you have on Claude Opus 5.5 doesn't tell you what you'll have afterward.